**Snappier lookups for a vinyl resale app**

Collectors at record fairs use Theo's app to photograph a record's center label and get the pressing details from Claude Opus 5.6 (`claude-opus-5-6`). Responses felt slow, so he lowered the image quality on the phone and again on his server. Lookups sped up, but catalog numbers are now misread.

Lossy compression, meaning JPEG or WebP in lossy mode, makes requests smaller and can reduce latency. It can also introduce artifacts that harm model performance, especially when multiple compression passes are applied, as in Theo's two-stage pipeline. Heavy JPEG compression, for example, can make text difficult to read.

To confirm that his settings suit the task, Theo should inspect the actual images sent to the Claude API. He saves the exact files his server submits, checks whether the label print survives, and removes the second pass or eases the compression if it does not.